**Assembling per-sentence speech into one clip**

Synthesizing Claude's reply one sentence at a time produces many small pieces of audio that have to be put together before they can be played as a whole. The Claude Cookbook's Python pattern for ElevenLabs does this in two steps. First, a fresh in-memory `io.BytesIO()` buffer gathers the streamed chunks of a sentence, and `audio_chunks.append(sentence_audio.getvalue())` saves them. Second, all saved sentences are concatenated with `b"".join(audio_chunks)` and passed to `Audio`.

```python
import io
from IPython.display import Audio

sentence_audio = io.BytesIO()
for chunk in audio_gen:  # ElevenLabs text-to-speech stream
    sentence_audio.write(chunk)
audio_chunks.append(sentence_audio.getvalue())

Audio(b"".join(audio_chunks))
```